**What `GET /v1/organizations/academy/enrollments` includes**

This Admin API endpoint lists only current members' Claude Academy enrollments that count toward your organization. The earlier of two events decides where one counts. Enrolling on Claude Academy ties it to the organization or personal account the member was signed in to at that moment. Bringing the course over from Skilljar, the former course site, ties it to wherever they were signed in when they first brought courses over. Later arrivals from Skilljar can also count toward your organization if any of those first courses does.